Berth bookings at a marina are handled by an agent on the Claude API that clicks through harbor software, is made to call a pricing tool, and asks a second model for guidance. Its developer wants a checklist before moving from Claude Sonnet 5 to Claude Sonnet 5.5, which has five breaking changes:

1. `thinking: {type: "disabled"}` returns a 400. Send `{type: "between_tools"}` at effort `high` or below to turn thinking off.
2. Forced `tool_choice`, which compels a tool call, returns a 400.
3. Thinking blocks, the reasoning parts of a response, are tied to the model and the conversation.
4. Computer use on the Claude API and Google Cloud needs the `computer_toolset_20260801` toolset.
5. The advisor tool rejects Claude Opus 4.8, Claude Opus 4.7 and Claude Sonnet 5 as advisors.

The marina agent's pricing call falls under item 2, its clicking under item 4 and its second model under item 5.